**Cancelling, choosing a runtime, and other `query()` controls**

To be able to cancel operations in the TypeScript Agent SDK, create an `AbortController` and hand it over as `abortController`. The JavaScript runtime is detected automatically, but forcing `'node'`, `'deno'` or `'bun'` is possible through `executable`, and any arguments for that runtime go in `executableArgs`. Beta features are switched on by listing them in `betas`. Callbacks that should run on hook events are registered under `hooks`. Every one of these is a property of the `Options` object given to `query()`.